Spend climbing from USD 900 to USD 3,200 while cost per lead climbs from USD 31 to USD 68 is a sign of saturation: the marketing channel is exhausting its audience instead of scaling up. Reading that pattern as success and advising a bigger budget is, according to the gotchas file of Anthropic's growth-pulse skill (in the small-business plugin), the most expensive single error that skill can commit.